Set Workspace Rate Limits, the Claude Platform Rate Limits API endpoint at `POST /v1/organizations/workspaces/{workspace_id}/rate_limits/{rate_limit_id}`, reports request problems with 400 and 404 errors. It returns 400 when the request is invalid or when the workspace has been archived. It returns 404 when the workspace isn't found, and also when `rate_limit_id`, the ID of the rate limit group's entry, names a group that the workspace can't use.